**Plugins in Claude Desktop: installing and connecting Salesforce**

**Plugins** in Claude Desktop is where each user installs the Salesforce plugin and connects it, once an admin has added the marketplace and the MCP server entry. The user finds the section carrying the marketplace's name, selects the Salesforce plugin and clicks **Add**. After installation, the user returns to **Plugins**, clicks **Add** beside **salesforce** under **From your organization**, and signs in to Salesforce in the browser.